**Context compaction and SDK-only token counts**

An application may have only SDK tracing, so its Claude Messages API requests have no API spans, and its token totals come from each `anthropic.messages.create` `CLIENT` span. If the API compacts the context of one of those requests, the span's `gen_ai.usage` input and output values need a supplement. Read `anthropic.usage.compaction.input_tokens` and `anthropic.usage.compaction.output_tokens` from the same span and add them. Requests that do have API spans are counted differently: skip their `CLIENT` span and sum the API spans, which include `anthropic.compaction`.